**Working out which app received an OAuth connection**

Code that identifies the app behind a newly granted OAuth connection in the Claude Compliance API feed (`GET /v1/compliance/activities`) has to accept two formats, because the client ID may be an untagged UUID or a tagged ID of the form `clid_…`. It also cannot assume that a `clid_…` value refers to one of the organization's own apps, as a different organization may have registered it. On the `platform_oauth_connection_granted` activity, this value is carried in `oauth_client_id`.